The 1M token context window is a Claude API feature on `/v1/messages` that is HIPAA eligible, so an organization with HIPAA readiness can use it inside that arrangement. It is also eligible for zero data retention (ZDR) in both forms, Legacy ZDR and the beta EFS ZDR (Enterprise Frontier Safeguards). Fine-grained tool streaming, on the same endpoint, carries identical ratings: eligible for HIPAA readiness, and eligible for Legacy and EFS ZDR.